A paralegal at a manufacturer has a long list of withheld documents to check before production, and the case is before a judge she has never dealt with. She wants to know which columns and how much detail the list needs before anyone reads a single row.

The privilege-log-review skill, in the litigation-legal plugin of Anthropic's claude-for-legal repository, puts that question first. Its Step 0 tells Claude, before reviewing any entries, to research the forum's privilege-log requirements: FRCP 26(b)(5)(A) or the state equivalent, any local rule variant, and the judge's standing orders. From these Claude is to identify the required fields, the level of description expected, and any category-log or metadata-log accommodations. The skill asks for primary sources to be cited. Only after this research does the entry-by-entry review begin.